A retired teacher has installed the Claude app on his Android phone and has heard from his grandson that he can chat with it out loud. He sees two small icons where he normally types and isn't sure which one starts a spoken back-and-forth.

What he wants is voice mode, in which he speaks to Claude and hears its replies. On mobile, whether iOS or Android, it takes four steps:

1. Open the Claude app on the device.
2. Tap the voice mode icon in the text input field. It is the sound wave symbol, next to the microphone icon.
3. Choose a voice.
4. Start speaking to begin the conversation.

The sound wave symbol is the one to tap. Voice mode is available on all plans, including Free, and is built to work best from a phone.